An office manager at a small architecture firm has installed Anthropic's human-resources plugin from the knowledge-work-plugins repository. The partners want to know why several designers left this year, and she isn't sure what to type to get started.

She needs the slash command for the people-report skill, which has this form:

```
/people-report $ARGUMENTS
```

The argument is the report type, and there are four choices: headcount, attrition, diversity, or org health. Attrition is the report on employee turnover, so for the partners' question she types:

```
/people-report attrition
```

If the partners later ask how many people the firm has in each team, she runs the same command with `headcount` as the argument. The plugin is designed primarily for Cowork, Anthropic's agentic desktop application, and the command also works in Claude Code.